**Q: Quickest way to pull Message Batch results from the Claude API in a terminal, no SDK?**

Use curl against `api.anthropic.com`. Set `MESSAGE_BATCH_ID` to the ID of your Message Batch and `ANTHROPIC_API_KEY` to your API key, then run:

```bash
curl https://api.anthropic.com/v1/messages/batches/$MESSAGE_BATCH_ID/results \
    -H 'anthropic-version: 2026-10-21' \
    -H "Authorization: Bearer $ANTHROPIC_API_KEY"
```

This sends a GET request with the version header `anthropic-version: 2026-10-21` and your key as a bearer token in the `Authorization` header. Keep the double quotes around the `Authorization` header so that the shell expands the variable. The response streams as a `.jsonl` file with one JSON object per request. Lines may arrive out of request order, so match them to your requests by `custom_id`.